Even when the due date has gone by, one supplier has stayed quiet, or the majority of bids are in, a sourcing event remains open. Only the buyer ends it, by closing it or by recording a decision. In the meantime every run reports a computed count of responses against the number sent and identifies the suppliers still unheard from. The Claude for Manufacturing plugin's supplier-quote-request skill sets this out under the heading "Never close on silence".